Money that arrives in 45 days cannot fund a payroll run due on Friday. For that reason, a ranked list of overdue invoices has to be measured against the cash forecast: which collections fall inside the forecast window, and whether they are enough to cover the shortfall. Claude is told to make this comparison and to state openly when a reminder will not help in time. The instruction appears in the collection step of plan-payroll, from Anthropic's Small Business plugin.